**Local-only tools from a cloud session**

Some steps need a tool that lives on your own machine, such as an Xcode build on a Mac, even though the Claude Code session doing the work runs in the cloud. Claude can run that build, read its outcome, and continue in the cloud once you connect your computer to the session (Pro, Max, Ultra, and Team plans, in self-started sessions outside a project). Claude Desktop provides the link, so it must stay open on that computer for the session to reach your tools and files.